"Session 3 progress:" is the label that heads the notes in Anthropic's example `progress.txt`, a freeform file for tracking a Claude agent's state across sessions. Completed items come first, then a "Next:" line naming the upcoming job, then a "Note:" line holding a warning:

```text
Session 3 progress:
- Fixed authentication token validation
- Updated user model to handle edge cases
- Next: investigate user_management test failures (test #2)
- Note: Do not remove tests as this could lead to missing functionality
```